# Exercise set: six workloads, strong fit or weak fit?

With programmatic tool calling on the Claude API, Claude writes a script that calls tools within a code execution container (version `code_execution_20260120` or later), and only the script's final output reaches the model. Classify each workload, then check the answers.

1. A nightly job looks up 20 customer records and lists the overdue ones.
2. A debugging agent runs one diagnostic, has Claude think about the outcome, and picks the next diagnostic from that reasoning.
3. A greeting bot makes one short profile lookup on the opening turn.
4. A research agent issues query after query and discards irrelevant hits.
5. A form assistant asks the user to confirm each step before the next tool runs.
6. An agent drives web pages through `browser_toolset_20260801`.

**Answers**

1. Strong. Fan-out or parallel work over many items, whether 20 records or 50 endpoints, suits a script.
2. Weak. Each call depends on Claude's reasoning about the one before, so the script has no way to skip the model round trip.
3. Weak. Few calls and small responses, above all on a first turn, can cost more in container and script overhead than they save. The opposite case, a large result that code filters, aggregates or summarizes before Claude's context receives it, is where the feature pays.
4. Strong. Iterative querying and result filtering dominate agentic search and retrieval.
5. Weak. The tools need immediate user feedback between calls.
6. Not possible. The browser use toolset accepts only `"direct"` in `allowed_callers`, and so does the computer use toolset, `computer_toolset_20260801`. Tools from an MCP connector are also excluded from programmatic calling.